**Giving a whole organization one subagent definition in Claude Code**

An administrator may want a Claude Code subagent definition to win even when a developer's project or user folder holds a subagent with an identical name. Markdown files stored in the `.claude/agents/` folder of the managed settings directory get that precedence. There is no new syntax to learn, since these files carry the frontmatter that project and user subagents already use. Definitions deployed this way by organization administrators are called managed subagents.